**Finding where a prompt breaks and checking its consistency**

Someone developing a prompt for Claude may want to discover the unusual inputs, or edge cases, on which it fails, and may also want confidence that results hold steady from one test case to the next. According to graded answers in the Claude Cookbook's RAG (Retrieval Augmented Generation) guide of July 2, 2024, both needs are served by Anthropic's Evaluation tool, and they are its two main advantages.